**A colleague told me the Market Researcher plugin pairs scale with customization when charting financial firms. Is that what it says?**

No, that pairing belongs to a different industry. For Financial Services, the Frameworks Reference of the Market Researcher plugin's competitive-analysis skill crosses scale with specialization. Its other common pair for Financial Services is product complexity × customer sophistication. Customization × scale does appear in the same file, but under Industrial. These are axis pairs for a 2x2 matrix, a grid whose two dimensions divide it into four quadrants. The file is `references/frameworks.md` in the competitive-analysis skill, found in Anthropic's GitHub repository anthropics/financial-services.